`client.beta().sessions().create(...)` starts a Claude Managed Agents (beta) session in the Anthropic Java SDK, and with a vault ID among its parameters the session can authenticate to the MCP servers that its agent declares. The call below refers to an existing agent by ID and version, names the environment, sets `asyncTools`, and ends with `addVaultId`, which supplies the vault that stores the MCP credentials.

```java
var session = client.beta().sessions().create(SessionCreateParams.builder()
    .agent(BetaManagedAgentsAgentParams.builder()
        .id(agent.id())
        .version(agent.version())
        .build())
    .environmentId(environment.id())
    .asyncTools(BetaManagedAgentsSessionAsyncToolsEnabledParams.builder().build())
    .addVaultId(vault.id())
    .build());
```